# Troubleshooting: a Claude Tag routine posts at the wrong time

A routine is standing work that Claude Tag runs in a Slack channel, such as a weekday standup summary. Its schedule runs in UTC, which explains both symptoms below.

## The time has been wrong since the first run

Check whether the setup message named a timezone. When it doesn't, Claude falls back to the timezone on your Slack profile, which may differ from the one your team had in mind. Write schedules in the form "every weekday at 9am Pacific" to avoid this.

## The time was right and then slipped by an hour

A daylight saving change is the likely cause. The routine's UTC time stays fixed, so its local time shifts one hour in the same direction as the clocks. A 9am Pacific routine runs at 10am once the clocks go forward, or at 8am once they go back. Each clock change produces such a shift.

## Confirm the time Claude set

Send this, and read the listed times as UTC:

```text
@Claude !scheduled
```

If the routine belongs to a different channel, add that channel's mention or ID:

```text
@Claude !scheduled #other-channel
```

Choose the channel from Slack's autocomplete list. Plain text that merely spells the channel name isn't accepted.

## Fix it

Both problems have the same remedy, which is to ask Claude for a reschedule. Identify the routine and give the local time you want, with its timezone:

```text
@Claude move the standup summary to 9am Pacific
```

Pausing or stopping works the same way, so "disable the Friday rollup" turns that routine off.